**How to migrate toolset `configs` code in Go, Java, C# and PHP for Claude Managed Agents**

The `agent_toolset_20260401` toolset in Claude Managed Agents takes a `configs` array of per-tool overrides. In typed SDKs, every entry is a member of a union discriminated by `type`. There are eight members, one per built-in tool, with names such as `BetaManagedAgentsWebFetchToolConfigParams`, `BetaManagedAgentsWebSearchToolConfigParams` and `BetaManagedAgentsBashToolConfigParams`.

**1. Check whether your code is affected.** Python, TypeScript and Ruby dicts or hashes containing just `name`, `enabled` and `permission_policy` need no edits. In Go, Java, C# and PHP, each entry is built from its per-tool type, so code written for an SDK version where all tools shared one config type has to change its construction.

**2. In Go, wrap the per-tool struct in the matching union arm.** The `...` marks the fields you fill in:

```go
BetaManagedAgentsAgentToolConfigParamsUnion{OfWebFetch: &anthropic.BetaManagedAgentsWebFetchToolConfigParams{...}}
```

The available arms are `OfBash`, `OfRead`, `OfWrite`, `OfEdit`, `OfGlob`, `OfGrep`, `OfWebFetch` and `OfWebSearch`.

**3. In Java, pass a built per-tool object to `.addConfig`.** The `...` stands for the builder's settings:

```java
.addConfig(BetaManagedAgentsWebFetchToolConfigParams.builder()...build())
```

**4. In C#, use an object initializer.** This one disables `web_fetch`:

```csharp
new BetaManagedAgentsWebFetchToolConfigParams { Enabled = false }
```

**5. In PHP, call `with` on the per-tool class:**

```php
BetaManagedAgentsWebFetchToolConfigParams::with(enabled: false)
```

Apply the same change to every `configs` entry, using the type that belongs to that entry's tool.